**Stopwatch as proof of caching**

*I've been timing my Claude calls from C# and treating the faster ones as prompt cache hits. My lead says that proves nothing. What should I look at?*

Read the usage data on the response instead of inferring from elapsed time. After a Messages call, the Claude C# SDK exposes two cache counters under `response.Usage`: `CacheCreationInputTokens` for input tokens that went into creating the cache, and `CacheReadInputTokens` for input tokens read from it. These are the values for verifying prompt cache hits.

```csharp
Console.WriteLine($"created: {response.Usage.CacheCreationInputTokens}");
Console.WriteLine($"read: {response.Usage.CacheReadInputTokens}");
```

In this snippet, `response` is the result of `client.Messages.Create`. Print both numbers for repeated requests that carry a `CacheControl` marker, and you have evidence that your lead can check.